**Q: I've heard design systems sometimes hold writing rules as well as colors and fonts. Does the Brand Voice plugin check Figma for that?**

It does. According to the discover-brand skill in Brand Voice, Tribe AI's plugin for Claude Cowork, Figma design systems often include writing guidelines alongside visual specs. The skill therefore checks file descriptions and comments for brand context, and looks for "voice and tone" sections within the design system documentation. Brand personality descriptions in design files are useful as well, since the skill notes that they reveal voice attributes.